A consulting firm's team lead notices that Claude keeps missing shared project files for one analyst. It turns out the analyst linked his personal account for the file app instead of his work one. The workspace admin has been sending reminder messages asking people to pick the right account.

Enterprise-managed auth, available on Claude's Team and Enterprise plans, replaces the reminders with a rule. It lets an admin authorize a connector centrally, and the admin can require that a connector only ever connects through managed authorization, which keeps personal accounts out of work tools. The requirement matters because browser sign-in and Managed authorization can both be on for a connector. In that arrangement, Claude tries Managed authorization first and prompts the user to sign in individually if it fails.